The maintainer of an open-source note-taking plugin gets the same issue filed repeatedly: users who reach Claude through different clouds ask whether letting Claude choose its own reasoning depth is production-ready where they are. He wants one accurate paragraph for the README.

The feature is adaptive thinking, where Claude determines for each request whether to think and for how long, turned on by setting `thinking` to `{"type": "adaptive"}`. Its status is stable on all of these platforms:

- Claude API
- Claude Platform on AWS
- Amazon Bedrock
- Amazon Bedrock (bedrock-runtime)
- Claude Models on Google Cloud (Anthropic managed)
- Claude Models on Google Cloud (Google managed)
- Microsoft Foundry

For completeness, the README can add that adaptive thinking is eligible for zero data retention (ZDR), with the caveat that restrictions apply to Covered Models.